**Security review flagged our Azure-to-Claude federation rule as "tenant-wide" even though it pins two values. What did we miss?**

Most likely your two values are `audience` and `tid`, and neither names a workload. In Anthropic's Workload Identity Federation, a federation rule decides which Microsoft Entra ID tokens can be exchanged for a Claude API access token. Every identity in your Entra tenant is able to request a token for the registered audience, and the tenant ID describes the whole tenant. A rule without an `oid` match (or a client ID match on `azp` or `appid`) therefore authorizes all managed identities and service principals in the tenant. Add `claims.oid` with the full object ID of the managed identity that should have access.